Sofia has just taken over a platform team and finds a long list of skills. She wants to tell which ones her people wrote, which came from Anthropic and which arrived with a plugin.

Each item returned by the `anthropic_beta_skills` data source, part of the Anthropic Terraform provider (`anthropics/anthropic`, public beta), has a `source` attribute. It is a nested object, and its `type` string says where the Skill comes from. There are four values:

- `"custom"`: authored by the platform user and private to their workspace.
- `"anthropic"`: published by Anthropic, shared and read-only.
- `"anthropic_example"`: an Anthropic-published sample Skill.
- `"plugin"`: resolved from an installed plugin.

Sofia reads `source.type` to pick out one group:

```hcl
data "anthropic_beta_skills" "all" {}

output "plugin_skill_ids" {
  value = [for s in data.anthropic_beta_skills.all.items : s.id if s.source.type == "plugin"]
}
```